**Getting a Google Doc out as Markdown, PDF or .docx**

Converting a Google Doc into a portable file means requesting a target MIME type. Markdown is `text/markdown`, plain text is `text/plain`, and HTML comes as `text/html` or zipped as `application/zip`. For rich or print formats there are `application/rtf`, `application/pdf` and `application/epub+zip`. OpenDocument text is `application/vnd.oasis.opendocument.text`, and .docx is `application/vnd.openxmlformats-officedocument.wordprocessingml.document`. All nine are the Docs targets of the Google Drive API v3 `files.export` endpoint, as listed by the google-drive-api skill in the google-drive plugin of Anthropic's claude-tag-plugins repository.